**Where do I actually go to create a Zoom app? I'm using the Zoom plugin for Claude and it keeps mentioning a "Marketplace."**

That is the Zoom App Marketplace, at marketplace.zoom.us. The Zoom plugin, a partner-built Claude plugin in Anthropic's knowledge-work-plugins GitHub repository, describes it as the place where developers create, configure and publish Zoom apps. The plugin's general skill includes a reference file, `partner-built/zoom-plugin/skills/general/references/marketplace.md`, that explains how to navigate the Marketplace developer portal. It covers getting started, the portal's sections, SDK downloads, credentials and publishing. For further reading it also points to Zoom's developer docs at https://developers.zoom.us/.